An operations assistant at a logistics firm has been asked to get a tone-of-voice document written. He dreads collecting decks, templates and old style guides by hand and feeding them in one at a time.

Tribe AI's Brand Voice plugin for Claude Cowork removes that step. Its discover-brand skill launches the discover-brand agent, which searches connected platforms for brand materials and writes a discovery report, a structured output of its findings with open questions. The agent returns that report via the Task tool, the same tool used to launch it.

The discover-brand skill then tells Claude to pass the report directly to the guideline-generation skill as structured input. The report replaces the need for users to gather sources manually, so the assistant does not have to assemble the files himself before guidelines can be generated.